Chat and Cowork numbers in the Claude Enterprise Analytics API can fall while total cost, total token usage, and overall active user counts hold steady. One cause is a shift in where usage is reported: users have moved to the experience that adds Cowork's features to claude.ai chat, and their usage went with them. Their earlier days are not reassigned. The relocated usage sits in the figures for Chat and Cowork unified.